Grace is an Admin of her engineering firm's Claude organization and wants to see which colleagues have finished their courses. She visits Claude Academy at home, looks for the company's numbers, and can't see them.

The feature she needs is Org reports, and opening it takes these steps:

1. Sign in to Claude Academy with the Claude account used at work.
2. Click the avatar in the top right and choose Org reports.
3. If claude.ai asks to approve access to reports, approve it.

When an admin still can't see the organization's report, Academy may be connected to a personal account or to another organization. Academy links to whichever account and organization were active at claude.ai during authorization. To switch, Grace signs out of claude.ai, signs back in with her work account (through company SSO, if that is how she signs in), and re-authorizes Academy.